Format, tone and one good example are what a person has to spell out so that Claude can repeat a task to their standard. The format gives the exact shape to fill in, the tone says who the output is for and how it should read, and a real output the person liked shows the quality bar. Describing these three is the core work of building a Claude skill, which then delivers them to Claude together. No technical background is required, since Claude can turn the description into a properly formatted skill file.